`model` on a `results.jsonl` row should be read from the Claude API response, never copied from the eval runner's configuration. The `/claude-api build-eval` workflow derives each case's cost from this value together with the row's `usage`. Two benefits follow from recording the response's value. After a developer swaps models, no stale rate carries over into the cost figures. If the swap failed to take effect, the rows show the model that really answered, and the problem is visible.